**We raised `limits.max_model_request_bytes` on self-hosted Claude Managed Agents. Should that go into the old config when we downgrade?**

Yes, unless you are returning to 0.16.x or earlier. If you raised `limits.max_model_request_bytes` or `limits.max_event_read_bytes`, copy the value into the old release's files. These are session size limits, and a session that has outgrown the old release's limits ends permanently at its next turn.

The exception is firm: release 0.16.x or earlier doesn't start when either setting is present. For those releases, skip this step and leave both settings out of the old files.